**Is Claude Ship all or nothing, or can we take just one of the agents?**

You can take them individually. Code Review, PR Steward and Claude Approvals, the three agents in Anthropic's Claude Ship, are adopted separately, repo by repo. There is one dependency, and it concerns the approval policy, the file in a repo that Claude Approvals follows. If that policy uses Claude's review, Code Review also runs on that repo, and the policy decides when it runs there. Such a policy starts billed Code Reviews even in observe mode, the setting in which Claude Approvals posts its decision but approves nothing.